**Smoke test for a self-hosted sandbox: what task, and where do I look afterward?**

Send the Claude Managed Agents (beta) session this task as a `user.message` event:

```text
Write the output of "uname -a" to hello.txt in your working directory.
```

Then read the file on the worker host, the machine where your worker process executes tool calls. With the `ant` worker started with `--workdir /workspace` on Linux or `--workdir ~/workspace` on macOS, the commands are:

```bash
cat /workspace/hello.txt     # Linux
cat ~/workspace/hello.txt    # macOS
```

On Claude Models on Google Cloud (Anthropic managed), where you write your own worker, look in that worker's working directory. If the contents describe your own host's kernel, the agent's tool calls ran on that host.